**Since moving to Claude Opus 5.6, my streams with strict tools go quiet and my client hangs up. Once I also got half a tool call. What should my streaming code do?**

Lengthen the idle timeout first. When you stream structured outputs or strict tool calls from Claude Opus 5.6, the output comes in bigger chunks, and as much as 30 seconds can pass between events. A shorter timeout can drop the connection during that gap.

For the partial call, check whether it received a `content_block_stop` event. A tool call without one is unfinished, so discard it: don't execute it, and don't send it back to the API. Be ready for such a stream to finish with an `error` event.